Ingrid leads a customer support team and has drafted a refund-reply procedure she wants Claude to follow the same way each time. Her testing so far is one prompt that looked fine, and she would like a more orderly plan.

The procedure is a custom skill, a folder with a `SKILL.md` file that Claude loads when a request matches its description. The recommended testing sequence has five stages:

1. Check the skill's files before uploading anything.
2. Try it in Claude Code, if she has it, which works from the terminal with no upload.
3. Upload it in claude.ai or the Claude desktop app.
4. Confirm that Claude loads it.
5. Measure whether it improves Claude's output.

Ingrid doesn't use Claude Code, so she skips the second stage. The last two answer different questions: seeing the skill load doesn't show that the answers are better with it.